Five jobs at an online furniture shop share one Claude API workspace, and only the product-description writer is moving to Claude Fable 5.2. The developer expects that turning on storage there will affect that single job.

It affects all five. Claude Fable 5.2 is a Covered Model, requiring 30-day data retention unless the organization qualifies to use it with zero data retention. The shop has a legacy zero data retention (Legacy ZDR) arrangement and can enable 30-day retention per workspace, but the setting covers the workspace's requests to every model, not only Covered Models. Other workspaces keep Legacy ZDR, so running the description writer in its own workspace leaves the remaining jobs unchanged.

The default workspace is a poor choice for this. Some apps let people sign in with a Claude Console account without choosing a workspace, their requests fall back to the default, and retention enabled there covers them too.